Can an organization on Claude Platform look up a Skill version deletion that happened last month? Only if recording was active at the time, because Agent Skills operations that take place while it is off leave no entry and can't be recovered. When it is active, creations and deletions of Skills and their versions are captured whether they came through a Developer API key, a CLI sign-in, or the Claude Console. The records appear in the Activity Feed, which requires the organization's Compliance API to be set up and on beforehand.